A user of Claude Desktop on 3P can sign in to the remote Microsoft 365 connector successfully and still be refused by it. This happens while the organization's tenant ID and client ID are not yet on the allowlist that Anthropic keeps for the connector service, an update that typically takes two to three business days after the IDs are sent. Until then, the connector answers with the text *Client application is not authorized for this resource*.